Kwame builds Windows software for a museum's virtual lectures. His layout has a large speaker view and a strip of tiny audience pictures, and he wants to pick the picture size for each one himself.

The Zoom plugin for Claude (`anthropics/knowledge-work-plugins`) lists five fixed resolution options in its Windows Video SDK example:

| Option | Resolution | Use case |
|---|---|---|
| `ZoomVideoSDKResolution_90P` | 160x90 | Thumbnails |
| `ZoomVideoSDKResolution_180P` | 320x180 | Small previews |
| `ZoomVideoSDKResolution_360P` | 640x360 | Standard |
| `ZoomVideoSDKResolution_720P` | 1280x720 | HD |
| `ZoomVideoSDKResolution_1080P` | 1920x1080 | Full HD |

The audience strip matches the thumbnail option. Resolution is the third argument of `subscribeWithView`, which renders a user's video canvas in a window:

```cpp
canvas->subscribeWithView(
    hwnd,
    ZoomVideoSDKVideoAspect_PanAndScan,
    ZoomVideoSDKResolution_90P
);
```

The example notes a maximum of two 720p subscriptions and recommends `ZoomVideoSDKResolution_Auto`, where the SDK chooses.